The Affinity MCP server, which connects Claude to the Affinity by Canva desktop app, is described in its Claude marketplace listing as a way to save time. The listing names two routes to that saving. One is automating repetitive tasks. The other is creating entirely new Affinity tools and workflows, which can be saved and then reused when the user needs them.